**What's the `init.sh` file I keep seeing mentioned for multi-window Claude agents, and who writes it?**

Claude writes it, at your encouragement. `init.sh` is an example name for a setup script, a convenience tool that gracefully starts the project's servers and runs its test suites and linters. It exists because a task that spans several context windows keeps resuming from a fresh one, and without such a script the same setup work gets repeated on each resume. The first context window is the natural time to ask for it, since that window is meant for building the framework (tests and setup scripts) that later windows rely on.